**Can I drop `api.anthropic.com` from the host allowlist? The list should be only what the agent's shell commands call, right?**

Keep it, unless your sandboxes call the API through a proxy. That proxy case is the one exception.

The list in question is `egress.fqdnGke.hosts` in the `cma-sandboxes` Helm chart for self-hosted Claude Managed Agents (beta). It applies when `egress.mode` is `fqdnGke`, a mode for GKE clusters with Dataplane V2 that limits connections to port 443 on the listed hosts. Two kinds of entries belong there: `api.anthropic.com`, and every host that your agents' commands need. If an agent runs `curl` against some service, that service's host name has to be listed. Add only hosts whose DNS you trust, because the mode allows any address that a listed name resolves to.